**Q: Quick check: tool search in the Claude Messages API has just four result error codes, and `file_not_found` isn't among them?**

Right on both counts. The type `ToolSearchToolResultErrorCode`, which lists the error codes for a tool search tool result, has exactly four values:

- `"invalid_tool_input"`
- `"unavailable"`
- `"too_many_requests"`
- `"execution_time_exceeded"`

The value `"file_not_found"` belongs to a different type, `TextEditorCodeExecutionToolResultErrorCode`, which has those same four values plus that fifth one. `BashCodeExecutionToolResultErrorCode` also shares the four and adds `"output_file_too_large"`. Neither extra value is part of the tool search type, so a switch over `ToolSearchToolResultErrorCode` needs only four cases for the values it defines.